**Q: I've reviewed plenty of runbooks. What's in the playbooks that oncall-kit drafts, and how can I tell which rows have evidence behind them?**

In Phase 1 of the `oncall-setup` skill in Anthropic's oncall-kit repository, Claude drafts one reference file per failure class, following the worked example `skills/triage/references/test-failures.md`. Each file holds symptoms, first checks generalized from the queries humans actually ran, a correlation table of "if you see X and Y, it means Z" mined from the resolutions, known-cause pointers into `lessons.md`, and escalation hints. Every mined row must carry provenance, a tag stating how often the pattern was seen:

```
(seen 3×: INC-nnn, INC-nnn, INC-nnn)
(seen 1×, unverified)
```